`IZoomVideoSDKVideoHelper` is the singleton that controls video in the Windows (C++) Zoom Video SDK, according to the video-sdk skill of the partner-built Zoom plugin in Anthropic's knowledge-work-plugins repository. An app gets it from the root `sdk` object rather than constructing it. Its methods include `startVideo()`, `stopVideo()` and `switchCamera(deviceId)`. Video events are delivered to `onUserVideoStatusChanged`, a callback on the app's delegate, the class that implements `IZoomVideoSDKDelegate`.

```cpp
IZoomVideoSDKVideoHelper* videoHelper = sdk->getVideoHelper();

videoHelper->startVideo();
videoHelper->stopVideo();
videoHelper->switchCamera(deviceId);

// Events arrive in delegate
void onUserVideoStatusChanged(...) override { }
```